Get Workspace Member, a beta organization endpoint of the Claude API, can be called from a shell with curl. The command below reads the Workspace ID from `$WORKSPACE_ID`, the User ID from `$USER_ID` and the API key from `$ANTHROPIC_API_KEY`, and it retrieves that one member of the Workspace:

```bash
curl https://api.anthropic.com/v1/organizations/workspaces/$WORKSPACE_ID/members/$USER_ID \
    -H 'anthropic-version: 2026-10-21' \
    -H "Authorization: Bearer $ANTHROPIC_API_KEY"
```